`experimental-claude-tag-2026-10-21` is the beta header for the Claude Tag API, which only Claude Enterprise organizations can use. The Anthropic Terraform provider attaches this header to its requests on your behalf, so a configuration that manages Claude Tag channels or workspaces never needs to set it. Going through Terraform doesn't change the API's own rules: the setting values it accepts, its rate limits, and its error codes apply to the provider's requests too.